# Code Review: A Script That Seeds Project Tag Values

The script below uses the Claude Admin API's Add Project Tag Value endpoint, part of the project tags beta for eligible Claude Enterprise organizations, to add names from a file to a tag key's list.

```bash
while IFS= read -r name; do
  curl https://api.anthropic.com/v1/organizations/apps/project_tag_keys/$PROJECT_TAG_KEY_ID/values \
      -H 'Content-Type: application/json' \
      -H 'anthropic-version: 2026-10-21' \
      -H 'anthropic-beta: ce-project-tags-2026-10-09' \
      -H "Authorization: Bearer $ANTHROPIC_API_KEY" \
      -d "{\"value\": \"$name\"}" > /dev/null
done < teams.txt
```

**Headers: approved.** The required `anthropic-beta` header is present. The `anthropic-version` line is optional and can stay.

**Discarded response: change requested.** A value that is already on the list, compared exactly and case-sensitively, is returned unchanged. That makes reruns harmless, but an archived value stays archived when it is sent again. With output going to `/dev/null`, the script cannot tell an active value from an archived one. Read `archived_at` in each response and report any value where it is not `null`.

**Unchecked input: change requested.** Lines go out exactly as read. The API answers `400` with `invalid_tag_value` for a value that has leading or trailing whitespace, an `anthropic:` prefix in any letter case, or control, line-break, invisible or blank-looking characters. The same error covers anything that is not a string of 1 to 256 characters, so a blank line in `teams.txt` fails as well. Clean each line before sending it.

**No retry: change requested.** A write that returns `503` may have applied, so the script should not record it as a definite failure. Retrying is safe. Send the same request again and use that response.